`tool_use` and `pause_turn` are the only `stop_reason` values on which a turn containing a `tool_use` block should go on to tool execution in the streaming beta tool runner of the Claude TypeScript SDK. Any other value means leaving the loop before the runner executes the tool. Zod validation is no substitute for this check, since truncated input can still satisfy the schema.

```typescript
class TruncatedToolInput extends Error {}

const hasToolUse = message.content.some((b) => b.type === "tool_use");
if (hasToolUse && message.stop_reason !== "tool_use" && message.stop_reason !== "pause_turn") {
  throw new TruncatedToolInput(`tool input cut off by ${message.stop_reason}`);
}
```